**Profile count for a ZDR rollout on Claude Platform: just the number of rows in our customers table?**

**Answer:** Don't assume that yet. If you offer end customers zero data retention (ZDR) on certain models, the first step is to classify each offering, and the classification sets how many user profiles you need. The same first step applies to a platform offering end customers Enterprise Frontier Safeguards.

A user profile is how Anthropic tells an end customer's Claude API requests apart from yours and from other customers'. A platform with several offerings classifies each one, then creates profiles according to the result. If you aren't sure about part of your product, ask your Anthropic account team.